**One item back: the channel or workspace is set up**

A single item in a filtered list confirms that Claude Tag has a settings record for the Slack channel or workspace that you asked about, and it reveals the ID that the Claude Tag API uses. That reading holds when every lookup parameter was sent. To resolve a workspace, pass Slack's ID as `slack_workspace_id` to List Slack Workspaces. To resolve a channel, pass `slack_channel_id` together with the required `slack_workspace_id` to List Slack Channels. Access to this beta API is restricted to Claude Enterprise organizations.